An engineering manager at a robotics startup wants firmer limits for new hires using Claude Code: a prompt before shell commands, no skipping of approvals, and no reading of files beyond the project folders.

The JSON on the Enterprise Admin Console's **Claude Code** page handles this:

```json
{
  "permissions": {
    "ask": ["Bash"],
    "disableBypassPermissionsMode": "disable",
    "disableAutoMode": "disable",
    "blockReadsOutsideWorkingDirectories": true
  }
}
```

Claude Code applies `permissions.deny` and `permissions.ask` as lists of rules. It applies `permissions.disableBypassPermissionsMode` and `permissions.disableAutoMode` when the value is `"disable"`, and `permissions.blockReadsOutsideWorkingDirectories` when it is `true`. The manager can also set `deniedModels` to a list of models and `maxEffortLevel` to an effort level.

A bare `Bash` ask rule stops asking for sandboxed commands if a developer sets `sandbox.autoAllowBashIfSandboxed` to `true`, unless the JSON sets that key to `false`.